Prompt caching for tools rests on one condition: the tool definitions, the schemas describing each tool, must be stable across requests. When they are, a developer on the Claude API caches them once, and the cached prefix can then be reused across thousands of requests at a lower cost for those tokens. This makes it the right choice for a tool list that is large but fixed. The definitions still take up the same number of tokens in the context window.